**Why JWT assertions are recommended for machine-to-machine MCP authentication**

A short lifetime and a signing key that need not be transmitted are the two reasons to favor one credential format over the other for machine-to-machine authentication in the Model Context Protocol (MCP). The format with those properties is the JWT Bearer Assertion, which is the recommended option. Simpler deployments can use a `client_id` and `client_secret` pair instead. Both formats are supported by MCP's OAuth Client Credentials extension.